**Decision guide: should an MCP client call `server/discover` first?**

`server/discover` is the discovery RPC that SEP-2575 ("Make MCP Stateless") added to the Model Context Protocol. The proposal, created 2025-06-18 on the Standards Track, is Final and stands as a historical record, so verify requirements in the current MCP specification. The RPC is the standard way for a server to advertise supported protocol versions, capabilities and other metadata.

**Writing a server?** There is no choice to make. Servers MUST implement the RPC.

**Writing a client?** The call is a MAY, and any RPC can be sent without it.

Call it first when:

- The client connects to different server implementations and needs to adapt to each one.
- You want the server's usage guidance. The result's optional `instructions` field describes the server and its features in natural language, and a client can include it in a system prompt so that an LLM understands the available tools better. Handle its absence, since servers may omit it.

Skip it when you already know what the server supports and you are prepared for errors. A call to an unsupported RPC MUST produce the JSON-RPC error `Method not found`, code `-32601`, with status `404 Not Found` over HTTP.

**Either way, requests stay self-contained.** Discovery does not stand in for the metadata on later requests. Each one needs its protocol version, client info and client capabilities in `_meta`. If any of those three is missing, the request is malformed and the server MUST reject it with `INVALID_PARAMS`, using `400 Bad Request` over HTTP.